`No agent configured` is an error that the server of the copilot-kit-ag-ui finance assistant quickstart (anthropics/claude-quickstarts) can report at boot. It signals two things together. First, `ant apply agents environments` has not been run in that directory, so no `claude-lock.json` exists there. Second, the three ID environment variables are not set: `ANTHROPIC_ENVIRONMENT_ID`, `ANTHROPIC_AGENT_ID` and `ANTHROPIC_AGENT_VERSION`.